Two people with little money to spend ask whether a cheaper image model would do. A yoga teacher only needs her presenter to stay recognizably the same person in a simple edit. A hot sauce maker needs his bottle's label and wordmark to come through.

The QuickDesign skill, shipped in the `quickdesign` plugin of anthropics/claude-plugins-community, gives them different answers. It says to skip its default, Nano Banana 2, in favor of `seedream-v4.5` when two conditions hold together. The user must be on a tight budget, and the edit must be a simple identity-pin, one that just holds the subject's identity and needs no fine-print or brand-text fidelity. The yoga teacher meets both conditions. The hot sauce maker fails the second, so he stays with Nano Banana 2, which the skill says handles brand text better but costs slightly more.